**How long does the cached git info in the Claude Code status line example last before it refreshes? I assumed it was once per session.**

It isn't once per session. The caching example for the Claude Code status line, the script-driven bar at the bottom of the interface, sets a constant named `CACHE_MAX_AGE` to 5, measured in seconds:

```bash
CACHE_MAX_AGE=5  # seconds
```

Before touching git, the script looks at its cache file. Git commands run in two cases only: the file doesn't exist yet, or it is older than 5 seconds. In every other case the script skips git and reads the stored values from the file. The Bash, Python and Node.js versions all use the same 5-second value.